**Q: Can I create or list Zoom sub accounts with an `:admin` scope? I assumed admin would be available for all the sub account calls.**

That assumption holds for only one of them. The Zoom plugin's granular OAuth scopes reference, the endpoint-to-permission table in the partner-built Zoom plugin in Anthropic's knowledge-work-plugins repository, lists nothing but `:master` scopes for three sub account endpoints. Listing sub accounts uses `account:read:list_sub_accounts:master`, creating a sub account uses `account:write:sub_account:master`, and disassociating one uses `account:delete:sub_account:master`. The exception is "Get sub account details", which is listed with both `account:read:sub_account:master` and `account:read:sub_account:admin`.